Deleting an account, managing a trusted device, going through step-up verification, and editing personal settings are tied to the member rather than to an organization, so the Compliance API Activity Feed sets `organization_id` to `null` for them, as it does for sign-outs and for email-link or social sign-ins. The types are `account_deleted`, `trusted_device_enrolled`, `trusted_device_credential_rotated`, `trusted_device_revoked`, `step_up_credential_enrolled`, `step_up_authentication_succeeded`, `step_up_authentication_failed`, and `claude_user_settings_updated`. Some entries of that last type do name an organization, and those are that organization's activities instead.